**Briefing: the three arguments of `anthropic_beta_organization_webhooks`**

In the Anthropic Terraform provider, which is in public beta, the `anthropic_beta_organization_webhooks` data source lists webhook endpoints. It takes three arguments, `betas`, `max_items` and `order`, and a configuration may leave out any or all of them.

| Argument | Type | Purpose | Behavior when unset |
|---|---|---|---|
| `betas` | List of String | Further values for the `anthropic-beta` header | `webhooks-2026-10-07` and the provider's `betas` are still sent |
| `max_items` | Number | Maximum number of items to fetch | All items are fetched |
| `order` | String | Sort order by `created_at`, the time an endpoint was created | `desc`, newest first |

**Header values.** The data source always sends `webhooks-2026-10-07` in the `anthropic-beta` header. Values listed in its `betas` argument are sent in addition to that value and in addition to the `betas` set on the provider itself. Three groups of values can therefore end up in the header: the fixed one, the provider's, and the data source's.

**Result count.** A `max_items` of 0 behaves the same as leaving the argument unset, and every item is fetched. It does not mean that zero items are returned.

**Sorting.** The `order` argument accepts two values, "asc" and "desc".

With no arguments at all, the data source fetches every webhook endpoint and lists the most recently created one first.